A developer of an invoice-reconciliation agent wants the Anthropic SDK inside each customer's sandbox to use that customer's credential, while renewal stays on her server. Drafting the settings file, she is tempted to include her app's client ID for completeness.

She should leave it out. Under Linked billing, part of the beta Claude Platform OAuth, the sandbox gets only the customer's OAuth access token, read through a configuration profile. She creates a configuration directory in the sandbox and adds the profile at `configs/customer.json`:

```json
{
  "version": "1.0",
  "authentication": {
    "type": "user_oauth"
  }
}
```

The authentication type is `user_oauth`, and there is no `client_id`. When a profile has a `client_id`, the SDK expects to find a refresh token in the file and refreshes the token itself. That conflicts with her design, since a sandbox should never hold the refresh token and her back end does the refreshing.